**Sorting many tests into folders**

Elena leads a team whose Claude Code plugin now has thirty test cases in one long list. She wants the invoicing tests together and the payroll tests together. Her first idea is to drop the related tests inside an existing test's folder.

That placement won't group them. For `claude plugin eval` (Claude Code v2.1.269 or later), a case is a directory with a `prompt.md`, a `case.yaml`, or both, and everything inside a case directory belongs to that case, including `graders/` and fixture files. To group cases, Elena nests them under a directory that is not a case itself:

```text
evals/
└── invoicing/
    ├── late-fee/
    │   ├── prompt.md
    │   └── graders/
    └── partial-refund/
        ├── prompt.md
        └── graders/
```

Here `invoicing/` has neither file, so it serves only as a grouping folder. Each nested case still needs at least one grader to load.